Choosing between Azure's token endpoints by hand is unnecessary for a workload that already depends on the Azure Identity client library, because the library makes that selection on all Azure platforms, including Azure Kubernetes Service (AKS) with Entra Workload Identity. The Microsoft Entra token it returns feeds the Anthropic Python SDK's `identity_token_provider`, or the equivalent option in other languages, for exchange into a Claude API access token. Using the audience app registration's client ID, ask for the scope `api://<APP_ID>/.default` from `DefaultAzureCredential`.